**Configuration review: settings proposed for Claude Desktop v6.28899.2**

An administrator of a third-party (3P) deployment on a Gateway connection proposed these settings for the release of 2026-11-19:

| Key | Proposed value |
|---|---|
| `inferenceGatewayAutoModeServerChecks` | `false` |
| `autoModeRules` | the company's own block and allow lists only |
| `sshHostSandboxUnavailable` | `refuse` |

**On `inferenceGatewayAutoModeServerChecks`.** The value addresses two real problems. This release made the gateway's provider run the safety check for Auto mode, Code's default, and with no result Code waited five minutes for someone to pick Continue before ending the turn. Auto mode requests also began carrying session details such as rules, folder paths, a user name and Git state, and a 401 or 404 from the gateway failed the turn. Treat `false` as temporary, since it avoids that failure only until Claude Code drops the built-in check. Checking the gateway is the other route.

**On `autoModeRules`.** This new key tells Auto mode in Cowork and Code what the organization trusts and what to block or allow. The draft lists omit `$defaults`; start each list with it to keep the built-in rules. Don't describe the block list as enforcement, because a model applies the rules and a block isn't guaranteed. Proofread the value as well, since a malformed one turns Auto mode off until it is fixed.

**On `sshHostSandboxUnavailable`.** The key is in beta. `refuse` stops new SSH sessions on hosts where Claude Code's sandbox can't start, and on all Windows hosts. Confirm that nobody depends on a Windows host, and read the key's help for the cases it doesn't cover.